Rafael, a librarian who writes some Python, wants to turn book summaries into vectors so that Claude can later answer readers' questions from a Pinecone database. Before processing everything, he wants to see what one such vector looks like.

The Claude Cookbook's February 2024 notebook "Retrieval-augmented generation using Pinecone" shows a minimal example with Voyage AI embeddings. It creates a Voyage client from a Voyage AI API key and calls the `embed` method:

```python
import voyageai

vo = voyageai.Client(api_key=VOYAGE_API_KEY)

texts = ["Sample text 1", "Sample text 2"]
result = vo.embed(texts, model="voyage-2", input_type="document")
print(result.embeddings[0])
print(result.embeddings[1])
```

The method takes a list of strings, the model name `voyage-2`, and `input_type="document"`. The vectors come back in `result.embeddings`, with `result.embeddings[0]` belonging to the first text. Rafael can replace the sample strings with two summaries and print their vectors.